In version 0.1.73 and later of the now-closed Claude Science desktop app on Windows, `claude-science uninstall --purge`, which removes the program and permanently deletes member data, asks for a typed `yes`. Adding `--yes` or `--quiet` skips the prompt:

```
claude-science uninstall --purge --yes
```

If neither flag is present and there is no terminal, the command exits with code 4 and removes nothing, not even the program.